Some organizations have a data and compliance configuration that Claude Science (beta) in Claude doesn't support yet. Their members should hold on to personal copies of needed files and chats whenever adding standalone app work is unavailable or switched off. Where adding is possible, it takes an Owner or Primary Owner to enable it, and with custom roles **Add previous Claude Science app work** must also be on in **Organization settings > Roles**. The organization-level control, located in **Organization settings > Claude Science**, is **Allow members to add previous Claude Science app work**.